Developers who want an integration to post Zoom chat messages as the authenticated user are working with the Zoom Team Chat API. A starting example for that case ships with the Zoom plugin, the partner-built Claude plugin for planning, building and debugging Zoom integrations, found in the anthropics/knowledge-work-plugins repository on GitHub. Within the plugin's team-chat skill, the example carries the title "Send Your First Message".